Artifacts in Claude Cowork differ in availability according to their creation date. Those created on or after August 19, 2026 are available on the desktop app and on web. Live artifacts, created before August 19, 2026, are available on the desktop app only.